Setting up a customer's bucket and key is an Enterprise Frontier Safeguards (EFS) onboarding step with a condition attached: it applies when the customer holds their own key and bucket. Its place in the sequence on Claude Platform is right after the step in which the platform waits for Anthropic to approve the customer's user profile.